**Resumable Messages model table**

Resumable Messages, the Claude Platform beta for resuming a turn with a token, works with the model IDs below.

| Family | Model IDs |
| --- | --- |
| Opus | `claude-opus-4-8`, `claude-opus-5`, `claude-opus-5-5`, `claude-opus-5-6` |
| Sonnet | `claude-sonnet-5`, `claude-sonnet-5-5`, `claude-sonnet-5-6` |
| Haiku | `claude-haiku-5-5` |
| Fable | `claude-fable-5`, `claude-fable-5-1`, `claude-fable-5-2` |
| Mythos | `claude-mythos-5`, `claude-mythos-5-1`, `claude-mythos-5-2` |

That makes 14 supported models across five families. The beta header for the feature is `resumption-2026-10-08`.